**Q: My struggling kids get frustrated in labs. If I use Anthropic's lesson differentiation skill, will it just give them something easier so they don't have to struggle?**

No. The `k12-lesson-differentiation` skill, published in the GitHub repository anthropics/k12-teacher-skills, takes the opposite position for science. Rule R4 of its science reference says the goal of below-level scaffolds is "to preserve productive struggle through sensemaking, not eliminate it." Supports are meant to carry students through the inquiry rather than around it. The rule also says never to route below-level students away from the investigation. Your below-level group keeps the investigation and gets scaffolds that help them make sense of what they observe.